Halving the batch size from the default 128 to 64, with `model.train(batch_size=64)`, is the first thing to try when an scvi-tools model will not fit on the GPU. Next comes a smaller architecture (`n_latent=10`, `n_layers=1`), then fewer genes via `sc.pp.highly_variable_genes(adata, n_top_genes=1500)`, then `torch.cuda.empty_cache()` between models. The last step, for a GPU that is too small, is `model.train(accelerator="cpu")`. Anthropic's bio-research plugin gives this ordered sequence in its scvi-tools troubleshooting guide under the CUDA out of memory issue.